**Why can't the script in my Skill fetch live exchange rates? I'm calling Claude through the API and the download never succeeds.**

Agent Skills used through the Claude API run in a sandboxed container, the one that belongs to the code execution tool, and that container has no network access. A script that tries to reach an outside URL for exchange rates cannot connect.

A second restriction applies in the same environment: there is no runtime package installation, so the script can't add a library while it runs either. Design the Skill around material it can reach locally. Skills can bundle resources such as reference files, datasets and templates in their directory, which suits data that doesn't have to be live.